Writing conversion code by hand is unnecessary when a TypeScript application passes data from a Model Context Protocol (MCP) server to the Claude API. The Anthropic TypeScript SDK ships beta functions that translate MCP types into the types the Claude API uses, which means less boilerplate for MCP tools, prompts and resources alike. All four come from `@anthropic-ai/sdk/helpers/beta/mcp`, and their names are `mcpResourceToFile`, `mcpResourceToContent`, `mcpMessages` and `mcpTools`.